`No audio detected from microphone` means a Claude Code voice dictation recording started but captured silence. Make sure the right input device is the system default and that its level isn't muted or near zero; look under Settings → System → Sound → Input on Windows, or System Settings → Sound → Input on macOS. `No speech detected` is a separate message: audio did reach the transcription service, yet no words were recognized. Speak nearer the microphone, cut background noise, and check that the dictation language matches the language you're speaking.